**Why SEP-1577 was written**

SEP-1577, "Sampling With Tools", is a Model Context Protocol (MCP) proposal created on 2025-09-30. Its motivation was that MCP sampling, the feature behind `sampling/createMessage`, had no support for tool calling at that time. Servers that used sampling had two options: emulate tool calls through complex prompting and custom parsing of the outputs, or stick to simpler, non-agentic requests. The proposal describes the protocol as it stood then, and the current MCP specification defines today's requirements.